The Bitrise MCP Server, which connects AI assistants to the Bitrise mobile CI/CD (continuous integration and continuous delivery) platform, covers five areas of work according to its Claude marketplace listing. Users can register and configure apps, trigger and monitor builds, and manage artifacts and caches. They can also orchestrate pipelines and ship releases to two stores, the App Store and Google Play.